**We show users whatever JSON Claude returns as "the result". We're adding an async `scan_repo` tool. Does anything change?**

One assumption does. Structured outputs work with async tools on the Claude Messages API, but Claude can end its turn while a call that you answered with `status: "running"` is still in progress. The JSON that you receive at that point isn't always the final answer, because the scan's outcome may not have reached Claude yet.

You can guard against this in either of two ways. Give your schema a field that says whether the work has finished, and read it before displaying anything as complete. Or check your application's own list of running calls before you treat the response as final. The API doesn't report which calls are running.